When a scan, a bug bounty report or a later round of testing turns up a finding in a Constrained Offering (a constrained product approved through Anthropic's Cyber Verification Program), the provider fixes it under a written process of its own. That process has to cover the offering, be documented and be consistent with industry standards. It is the vulnerability management program that the Anthropic Cyber Defender Program Requirements oblige the customer to maintain.